Aiko administers Slack for a manufacturer whose incident channel is shared between several workspaces of one Enterprise Grid. She is mapping how a Claude Tag setting for that channel could originate under a workspace other than the one she is looking at.

The setting-source type defined in the Claude API's beta Claude Tag endpoints, including List Slack Workspaces, covers that case. A source in `sources` with `type: "slack_grid_channel"` means the value comes from the addressed channel as it is set up under another workspace of the same Grid. Its `slack` field holds Slack's own identifiers for the channel under that other workspace. A channel shared across the Grid keeps a single Slack channel identifier in every workspace that sees it, so Aiko will recognize the same channel identifier each time.